Output limits at a parking app are set by a house rule: estimate the length of the reply and allow that much. For a job that rates driver feedback with a single word, the rule yields a tiny number.

That rule doesn't work for Claude Haiku 5.5 (`claude-haiku-5-5`). This model thinks by default, and its thinking counts toward `max_tokens`, so the limit must have room for both the thinking and the word that the app finally reads. Anthropic's Python example for the Message Batches API, which runs many Messages API requests asynchronously, gives a one-word classification `max_tokens=1024`:

```python
params = MessageCreateParamsNonStreaming(
    model="claude-haiku-5-5",
    max_tokens=1024,  # covers thinking plus the visible answer
    output_config={"effort": "low"},
    messages=[{
        "role": "user",
        "content": f"Classify as positive/negative/neutral (one word): {text}",
    }],
)
```

The parking app uses 1024 for each feedback request in place of the estimate based on reply length.